Before Priya, a product manager, can share a roadmap with an outside design studio, she needs a non-disclosure agreement (NDA) in motion. She would rather not leave her conversation with Claude to file the request, but she worries about a wrong company name slipping through.

With the Chamelio connector, Claude can start a new workflow run in Chamelio, the platform for in-house legal teams, and an NDA request is the example that Chamelio's listing gives. Claude starts the run after confirming the values with the user. Priya can tell Claude to start a new NDA request for the studio, check the values that Claude puts in front of her, and correct anything wrong before the run begins. Starting a request is different from approving or signing it: according to the listing, the connector never approves, signs, edits or deletes contracts.